# Design Note: Starting With a Model Grader and One Average Score

**Context.** A team needs to measure prompts written for Claude on Google Cloud's Vertex AI. The design follows Claude Academy's course for that platform and is implemented in Python.

**Decision 1: every output receives a numeric grade.** A grader converts model output into measurable feedback, which gives an objective signal of quality. We use the typical scale, on which 10 marks high quality and 1 marks poor quality.

**Decision 2: the first grader is a model grader.** This kind of grader makes one additional API call in which an AI model evaluates the output. It is often the easiest type to implement, and it is flexible enough to assess helpfulness, safety, completeness, instruction following and general response quality.

**Decision 3: the prompt's performance is summarized as a mean.** After all test cases have run, their scores are averaged into one concrete number to improve:

```python
from statistics import mean

def run_eval(dataset):
    results = []
    for test_case in dataset:
        result = run_test_case(test_case)
        results.append(result)

    average_score = mean([result["score"] for result in results])
    print(f"Average score: {average_score}")

    return results
```

The `run_test_case` function runs the prompt on one test case, grades the output and returns a dictionary that includes `"score"`. The full list of results is returned after the average is printed.

**Known limitation.** A model grader can be somewhat capricious, and clearer guidance might improve its judgments. We accept it as a starting point for objective evaluation and plan to iterate on the grading prompt.